Staff at a design agency complain that Claude keeps proposing meeting rooms that someone else took ten minutes earlier. The developer, Farah, had published room availability on the MCP server as an attachable document, reasoning that read-only data belongs there.

Being read-only doesn't settle the choice. An attached MCP resource shows the data as it was when the message was sent, and rooms get booked all day. Data that Claude looks up during a task should be an MCP tool, because Claude can call a tool whenever the task needs fresh data.

Farah replaces the document with a tool, `find_available_rooms`, which lists the rooms available at a given time. It is a tool even though it only reads data. Claude can then check availability while booking a room with `book_room`.